The communications director of a logistics firm has messaging spread over a wiki, shared drives, chat channels and recorded calls. He wants AI-written copy to sound like his company and wonders whether one tool can both find the material and hold new writing to it. Tribe AI's Brand Voice plugin for Claude Cowork is described in its README as doing this: it "transforms scattered brand materials into enforceable AI guardrails." The work runs in three steps. First it searches Confluence, Google Drive, Box, SharePoint, Slack, Gong and Granola to discover how the company actually communicates. Then it writes LLM-ready brand guidelines, meaning guidelines in a form a language model can follow. Finally it validates AI-generated content against those guidelines.